Finding out whether a newly written Claude Code plugin skill is ready involves a review of its description, writing style and organization, followed by a check that it actually loads when the expected triggers appear. After that, the author keeps improving it based on how it is used. The plugin-dev plugin's skill-development skill names these final three of its eight workflow steps validate, test and iterate.